An admin may want Claude to keep the same guidance in mind each time a session starts in a given Slack channel, across a workspace, or throughout the organization. Claude Tag handles this with text attached to that scope, which Claude reads in every session there. In the Claude Tag admin settings, this standing guidance is called **Custom instructions**.